**We're on Legacy ZDR. Where do we start with Claude Fable 5.2?**

*I assumed our legacy zero data retention arrangement covers any Claude model, since Claude Opus 5 runs fine under it. Is the move to Claude Fable 5.2 only a code change?*

Sort out retention before touching code. Claude Opus 5 is available under legacy zero data retention (Legacy ZDR), but Claude Fable 5.2 requires 30-day data retention and isn't offered under Legacy ZDR unless Anthropic expressly authorizes it.

Your first migration step is therefore one of two things: turn on 30-day retention for the workspace, or confirm your eligibility with your Anthropic account team. On the Claude API, a Claude Fable 5.2 request from an organization or workspace that lacks 30-day retention returns a 400 `invalid_request_error`.